**Study blocks and exam formats in the claude-for-legal law-student plugin**

Scheduled study blocks in Anthropic's law-student plugin come from the list of classes a student gives at setup, and the kind of exam that `/law-student:exam-forecast` and `/law-student:irac-practice` prepare the student for is driven by the exam format captured for each class. Both `/law-student:study-plan` and `/law-student:outline-builder` draw on the same set of setup answers. All of this information is collected in one place: Part 1 of the `/law-student:cold-start-interview` skill in the claude-for-legal repository.